# Troubleshooting: verification prompts when opening a Claude Code Remote Control session

These entries apply when Trusted Devices is on. With that setting, interacting with a Remote Control session (a local Claude Code session reached from claude.ai, the Claude mobile apps, or Claude Desktop) takes both an enrolled device and a sign-in no older than 18 hours.

**A new device asks me to sign in again.**
Every browser, phone, and desktop app enrolls a separate credential. On first use you might be sent through your normal sign-in flow, SSO included if configured, and completing it enrolls the device.

**I was never asked to enroll.**
Claude Desktop and the mobile apps can enroll when you sign in. A browser can enroll if you open a Remote Control session within minutes of signing in.

**A biometric or passkey prompt appeared on an enrolled device.**
Your sign-in has passed 18 hours, so the next Remote Control interaction shows one Face ID, Touch ID, Windows Hello, or passkey prompt. Confirm it, or sign in again.

**I got a full sign-in with no quick prompt.**
Confirming in a browser or the desktop app needs a passkey on your account that works on that device. Without one you sign in again, as do phone users without biometrics.

**My computer lacks Face ID, Touch ID, and Windows Hello.**
In Claude Desktop, sign in again when prompted. In a browser, either sign in again or use a hardware security key that you already added as a passkey.

**My browser keeps working past 18 hours.**
The limit has an exception when claude.ai accepts a device-bound sign-in. Some browsers, such as Chrome, can tie a sign-in to a key stored on the computer.